Review a request's settings before your code forwards it from a Claude model that refused to one that might answer. The settings have to suit the new model, and being a retry after `stop_reason: "refusal"` does not change how the request is checked on the Claude API. The reason is ordinary request validation: the second model validates whatever it receives in its usual way.